`web_fetch`, like `web_search`, runs on Anthropic's servers whether a Claude Managed Agents environment is `"cloud"` or `"self_hosted"`. The pair is the exception in a self-hosted sandbox, where bash, file operations and code otherwise execute in your own container. Control over them sits in the agent toolset: either tool can be turned off there, or restricted with the `allowed_domains` and `blocked_domains` settings.